**Free trials and auto-renewal in marketing-claims-review**

The marketing-claims-review skill, found in the product-legal plugin of Anthropic's claude-for-legal repository, groups free trial, auto-renewal and negative option offers into a single disclosure overlay, its term for a fact pattern that brings an additional disclosure regime. When copy includes such an offer, the skill tells Claude to research the current conspicuousness and consent requirements for the auto-conversion terms.